Whom should a veterinary supply startup contact to get Claude connected to its private product database? The database sits behind a Model Context Protocol (MCP) server with no public endpoint, and the lead developer has settled on an MCP tunnel, which gives Claude a path to a server inside a private network. What she lacks is access to the feature.

The route depends on the product. On Claude Platform, which serves apps and agents built with the Messages API or Claude Managed Agents, MCP tunnels are in research preview, and she requests access to that preview. In Claude Enterprise, which serves organization members working in claude.ai, MCP tunnels are available, and she asks the startup's Anthropic account team.

Her ordering bot calls the Messages API, so the research preview request is the one to make. Adding claude.ai use later would take Claude Enterprise access and its own tunnel.